MT Newswires' global newsroom is where the news served by the company's MCP server originates. In its Claude marketplace plugin listing, MT Newswires states that this newsroom is "trusted by leading banks, brokerages, and data providers." The statement is the company's own claim about who relies on its reporting, and it identifies those organizations by category.